**Zoom Meeting SDK on Linux: system requirements**

The Meeting SDK Linux reference, part of the partner-built Zoom plugin for Claude in the GitHub repository anthropics/knowledge-work-plugins, sets out what a machine needs before it can build against the Zoom Meeting SDK. The listed operating systems are Ubuntu 22+, CentOS 8/9 and Oracle Linux 8. The architecture is x86_64. For build tools, the reference asks for cmake 3.16+ and gcc/g++ with C++11 support.